Read-only credentials are the exception to the usual way of looking up paths in a Claude Tag Bundle. Normally, reading a credential gives the current text of its paths. For a read-only one, the paths appear only in claude.ai, so reading the credential doesn't reveal them. The Activity Feed is no alternative, since its rule events, `ccr_agent_proxy_rule_created` and `ccr_agent_proxy_rule_updated`, hold no path prefix or path pattern text to compare. The Claude Tag API, currently in beta, is limited to Claude Enterprise organizations.